**`answers` values for multi-select questions (Claude Agent SDK)**

The `answers` object returns a user's selections for `AskUserQuestion`, Claude's clarifying-question tool in the Claude Agent SDK, keyed by question text. For a multi-select question (one with `multiSelect` set to `true`), the value can take either of two forms: an array of labels, or the labels joined with `", "`. This Python fragment uses the array form:

```python
"answers": {
    "Which sections should I include?": ["Introduction", "Conclusion"],
}
```

The joined equivalent is the string `"Introduction, Conclusion"`.